Stopping Claude from answering while a Slack guest is in a channel can be done at the workspace level with a `guest_policy` of type `restrict`. First get the workspace ID, prefixed `slws_`, from List Slack Workspaces. Then pass it with the new setting to the Python method `slack_workspaces.update`, part of the Claude Tag API, which Claude Enterprise organizations alone can use during its beta.

```python
client = anthropic.Anthropic()

client.beta.organization.claude_tag.slack_workspaces.update(
    "slws_011CZkZnWa7xPc3uJfZe5LgT",
    settings={"guest_policy": {"type": "restrict"}},
)
```